# Troubleshooting: messages and emails in Claude for Android

Claude for Android can draft a text message or email and show it as a card in the conversation. Tapping the card opens your messaging or email app with the content pre-filled. The feature is supported on all Claude plans and needs no permission, because it uses Android's sharing system.

## Claude never offers to use the app

Claude offers an action when it determines that one would be helpful. If no card appears:

- Confirm that you have the latest version of Claude for Android.
- State plainly that you want to send a message. For example: "Draft an email to my supervisor about the project update."
- Restart Claude for Android and ask again.

The same three steps apply when Claude doesn't offer to create a calendar event or set a timer.

## No sharing options show up for the draft

First check that messaging and email apps are installed on the phone and set up. Then try clearing the cache of Claude for Android from the device settings:

1. Go to your app settings and select "Claude" from the list.
2. Select "Storage & cache."
3. Tap "Clear cache."

## The draft looks different after it opens

Your Android apps may format content slightly differently than Claude does, so the text in your email or messaging app may not match the preview exactly. You can always edit it in that destination app before you send it, and you should review it there each time.